A chief operating officer at a furniture manufacturer has watched one department try Claude. She now wants it used across purchasing, finance and customer support, but her own staff lack the time to lead that work, so she asks where outside help can be found.

The Claude marketplace has a page for this, called Service partners, at claude.com/marketplace/service-partners. It is a directory of outside firms, and it opens with the line "Bring in certified experts to roll Claude out across your entire organization." The directory lists 420 partners in total. Each entry gives the firm's name, a description of what it does and a label for its tier, and the name is a link that opens in a new tab. She can read through the descriptions and follow the links for firms whose work matches a company-wide rollout.